# How to launch a dynamic workflow from the Claude Agent SDK in Python

The Claude Agent SDK can run a multi-step task as one agent working step by step, as a set of subagents (workers that a lead agent spawns), or as a dynamic workflow, which is a script that the Claude Code runtime executes. These steps set up the third option. Dynamic workflows are available on all paid plans, with Anthropic API access, and on Amazon Bedrock, Google Cloud's Agent Platform, and Microsoft Foundry.

**1. Install a recent SDK.** The feature needs Claude Code v2.1.154 or later. The Python SDK bundles the Claude Code CLI that it drives, and releases from 0.2.90 onward bundle a compatible one.

```
%pip install -U "claude-agent-sdk>=0.2.90" python-dotenv
```

**2. Allow the `Workflow` tool.** Claude calls this tool to launch a workflow. Tools listed in `allowed_tools` are auto-approved by the SDK, which matters because SDK runs have no interactive permission prompts.

```python
from claude_agent_sdk import ClaudeAgentOptions

options = ClaudeAgentOptions(allowed_tools=["Workflow"])
```

The subagents that the workflow spawns inherit this allowlist, so add the other tools that their work calls for.

**3. Ask for a workflow in plain words.** The prompt has to request one directly:

```python
prompt = (
    "Use a workflow to fact-check each claim in investor_update.md "
    "against the files in sources/."
)
```

Steps 2 and 3 together are the whole trigger: the tool on the allowlist and the request in the prompt. When Claude calls `Workflow`, it passes a JavaScript orchestration script that it wrote for the task. The runtime executes that script in the background while your `query()` stream stays live and receives progress events.